The MCP Server Card Working Group treats internationalization of Server Card content as out of scope, with a condition attached. The exclusion holds until an i18n (internationalization) approach is defined for the Model Context Protocol as a whole. The group that defines the Server Card format therefore does not take on internationalization of card content before that MCP-wide approach exists.